**A Diligence Process in Sequence with dd-checklist**

The dd-checklist skill belongs to the private-equity vertical plugin in Anthropic's GitHub repository anthropics/financial-services. Its job is to generate and track due diligence checklists fitted to a target's sector, deal type and complexity, with request lists, status tracking and red flag escalation across all major workstreams. Its five steps and its standing notes can be laid along the course of a deal.

**At kickoff (Step 1).** Claude scopes the diligence by asking the user about the target and the deal.

**Once the scope is set (Step 2).** Claude generates a checklist for the workstreams, which are the subject areas of diligence, tailored to the sector.

**While requests are out (Step 3).** The status of every item is tracked. Priority goes to items marked P0 that are gating to the letter of intent (LOI) or to close. Where the seller is slow to respond, Claude is told to flag the item, since slowness may indicate issues. Claude is also told to cross-reference what the data room holds against the checklist so that gaps are identified.

**As problems surface (Step 4).** Claude maintains a running red flag summary.

**For reporting (Step 5).** The default output is an Excel workbook with tabs per workstream. A summary dashboard reports % complete by workstream, outstanding items and red flags, and a weekly status update format serves the deal team.

**Until diligence ends.** The skill calls the checklist "a living document" and has Claude update it as diligence progresses.